**Reading analytics and changing settings for a Zoom recording**

Analytics for a Zoom meeting or webinar recording are available in two forms: details from `GET /meetings/{meetingId}/recordings/analytics_details` and a summary from `GET /meetings/{meetingId}/recordings/analytics_summary`. Updating meeting recording settings requires PATCH on `/meetings/{meetingId}/recordings/settings`, operation ID `recordingSettingsUpdate`, and reading them requires GET on the same path, operation ID `recordingSettingUpdate`. These are Cloud Recording operations in the Zoom Meetings API, as inventoried by the partner-built Zoom plugin in Anthropic's anthropics/knowledge-work-plugins repository.